Reporting by project tag through the Usage and Cost Analytics API (beta, Claude Enterprise only) depends on three tag-related prerequisites. The organization needs access to project tags, which are labels on claude.ai projects. Its projects must be tagged, either in claude.ai or through the Admin API. It also needs the tag key, derived from the tag's name on the tags page (claude.ai/admin-settings/tags, under Organization settings) by lowercasing it and putting an underscore in place of each space. Cost code thus yields `cost_code`.